# How to port Claude Agent SDK options from TypeScript to Python

Moving an agent from the TypeScript Claude Agent SDK to the Python one means translating the fields of `Options` into the fields of `ClaudeAgentOptions`.

**Step 1: convert multi-word names from camelCase to snake_case.** TypeScript's `permissionMode` becomes `permission_mode` in Python, and the other multi-word feature options follow the same pattern:

| TypeScript | Python | Purpose |
| - | - | - |
| `mcpServers` | `mcp_servers` | External tool servers that the agent connects to with MCP |
| `outputFormat` | `output_format` | Schemas for structured output |
| `enableFileCheckpointing` | `enable_file_checkpointing` | File checkpointing, so that file edits can be rewound |

**Step 2: copy single-word names as they are.** `agents`, `hooks`, `skills`, `plugins`, `resume`, `effort` and `sandbox` are spelled the same in both languages. For instance, `effort`, the option for how much work Claude puts into responses, needs no renaming.

**Step 3: rewrite the object as keyword arguments.** This TypeScript object:

```typescript
const options = {
  model: "claude-sonnet-5",
  allowedTools: ["Read", "Glob", "Grep"],
  maxTurns: 8,
};
```

turns into this Python call:

```python
options = ClaudeAgentOptions(
    model="claude-sonnet-5",
    allowed_tools=["Read", "Glob", "Grep"],
    max_turns=8,
)
```

**Step 4: watch for options that break the pattern.** The option that lets tools reach files outside the working directory is `additionalDirectories` in TypeScript but `add_dirs` in Python. The `env` option keeps its name but behaves differently: TypeScript replaces the subprocess environment with the values given, while Python merges them over the inherited environment.